A student building a flashcard maker follows an old tutorial, copies its model ID into a Claude API call, and finds that the model isn't available. Trying IDs from other old blog posts gives the same result.

Four Claude 3-series models were retired in 2026 and are no longer available:

- Claude Opus 3, `claude-3-opus-20240229`: Jan 5, 2026
- Claude Sonnet 3.7, `claude-3-7-sonnet-20250219`: Feb 19, 2026
- Claude Haiku 3.5, `claude-3-5-haiku-20241022`: Feb 19, 2026
- Claude Haiku 3, `claude-3-haiku-20240307`: Apr 20, 2026

These dates are for the Claude API, Claude Platform on AWS, Claude Models on Google Cloud (Anthropic managed) and Microsoft Foundry. Amazon Bedrock and Google-managed Google Cloud models have their own schedules.

The student needs a model that is still served. Pulling terms and definitions out of class notes is extraction, one of the uses that Claude Haiku 5.5, the current Haiku, is meant for.